`cache_miss_reason` in cache diagnostics does not always describe a difference between two Claude Messages API requests. When its `type` is `previous_message_not_found` or `unavailable`, no comparison was produced at all. The result therefore cannot be interpreted together with `usage.cache_read_input_tokens`, the count that shows whether the prompt cache hit. A response like this one leaves the question of a changed request unanswered:

```json
{ "diagnostics": { "cache_miss_reason": { "type": "unavailable" } } }
```